A startup founder is designing a Zoom note-taker and has to decide which work happens during the call and which can wait. He would like tasks to show up while people are still talking, and he is unsure when to produce the recap.

The Zoom plugin's AI Integration guide, in Anthropic's knowledge-work-plugins repository, treats the two jobs differently in its latency table. Action item extraction has a target latency under 5 seconds, and the guide recommends processing paragraph by paragraph. Summarization has no figure in seconds: its target is listed as "Post-meeting", with the recommendation to process after the meeting ends.

Following that guidance, his note-taker handles the transcript one paragraph at a time to extract action items within 5 seconds, and it holds the summary until the call is over.